A hobbyist has written a Python function named `get_current_datetime` that returns the current date and time, and it works perfectly when he runs it himself. Yet his chatbot, built on Claude through Vertex AI, never uses it. The function sits in the same file as the chat code, and he expected that to be enough.

Writing a tool function, a Python function that Claude can call for additional data, is only the first step of tool use. Two more steps follow:

1. Create a JSON schema that describes the function to Claude.
2. Integrate the function into the chat system.

The function itself is straightforward Python. The complexity lies in properly connecting it to Claude's tool-calling system. His next task is to write the JSON schema for `get_current_datetime`, and after that to wire the tool into his chat code.